Two teams at an auto parts retailer finish tuning Claude-powered tools in the same week. The fitment lookup team scored every round on its whole case set with no split. The product description team divided its cases three ways and kept one slice unused. Both want to know what number to report.

The hill-climbing workflow for Claude apps (`/claude-api hillclimb`) answers each case differently. With no train/test split, the fitment team reports the whole-set delta between baseline and winner and labels it **directional**, since the cases it read while iterating are the same ones being scored.

With the optional three-way split, the description team runs the held-back test slice now, at the end, on two versions only: the baseline and the winner. The intermediate rounds are not run on that slice. The resulting baseline-versus-winner delta is the headline.